Chain of custody for exported data depends on documenting where each record originated and how it was fetched. An export job should save the endpoint it called, the query parameters it sent, and the time of the run, plus a hash of every individual record's content. Together these values form the provenance metadata to keep alongside Compliance API exports.